**How does the Slack plugin's `draft-announcement` command want an announcement to open and close?**

Three of the command's formatting practices deal with structure. The most important information goes first; the instruction is "Lead with the most important information — don't bury the point." The opening line should be clear and descriptive enough to work as a headline. The ending should be a clear call to action or next step, though that last practice carries the condition "if applicable," so an announcement that asks nothing of its readers does not need one. The command is part of the partner-built Slack plugin in the anthropics/knowledge-work-plugins repository on GitHub.